# Troubleshooting: Claude Code is not starting on the default model you set

**Symptom.** You added the `ANTHROPIC_MODEL` environment variable, which sets Claude Code's default model for terminal sessions, but Claude Code does not appear to be using the model you chose. Check your setup against each point below.

**Is the session running in a terminal?** The `ANTHROPIC_MODEL` variable, like the `--model` flag, applies to terminal sessions. In Claude Desktop, change models with the `/model` command, which works both there and in the terminal.

**Did the export go into the file for your shell?** Each shell has its own config file. With zsh, the macOS default, the line belongs in `~/.zshrc`. This pair of commands sets Sonnet 5.5:

```
echo 'export ANTHROPIC_MODEL="claude-sonnet-5-5"' >> ~/.zshrc
source ~/.zshrc
```

With bash, the Linux default, it belongs in `~/.bashrc`. This pair sets Fable 5.2:

```
echo 'export ANTHROPIC_MODEL="claude-fable-5-2"' >> ~/.bashrc
source ~/.bashrc
```

**Did you apply the change?** The `source` command in each pair applies the edited file, and it should name the same file you appended to.

**Did you restart the terminal?** The procedure finishes with closing the terminal completely, reopening it and running `claude` in the fresh session. Once that is done, the model you exported serves as the default for all future Claude Code terminal sessions.